A Slack workspace that is already paired with one Claude organization, frequently a trial org, blocks the pairing step when an admin sets up Claude Tag from a different Claude organization. The admin pastes the pairing code and expects the console to take it, but the existing pairing causes a rejection. The wording on screen is "Already connected to a different organization".